**Attached files are read-only, so they don't count toward workspace size?**

*I'm turning on file copying for our self-hosted Claude Managed Agents sandboxes on Kubernetes. I planned to size the workspace for scratch work alone, since inputs and outputs are kept in the file store.*

They do count. Set `sandbox.workspace.size` in the sandbox values file high enough to hold three things together: the files attached to a session, which appear read-only under `/mnt/session/uploads`; the outputs that the agent writes under `/mnt/session/outputs`; and the session's working directory.

Each environment has its own sandbox values file, where `sandbox.files.enabled` is also set to `true`, so review the size in every one. Apply it with `helm upgrade` on the sandbox chart. File copying is part of the Files API preview.